**If one of our engineers creates a personal access token for Claude Security, it's limited to that person's own permissions, correct?**

Correct. A user of Claude Security, Anthropic's vulnerability-scanning product, can create a personal access token in Claude Security settings, and that token can only see and change what the user can. For example, an engineer who cannot view a given project does not gain a view of it through the token. Anthropic described these tokens alongside the Claude Security API, which was new in the October 21, 2026 release and lets teams integrate Claude Security into existing workflows.